Rough notes for a grant application sit in front of a community garden coordinator. He needs a first version, he expects his committee to leave remarks on it, and he wants to see changes as he goes.

The Zoom Canvas listing on the Claude marketplace describes three abilities that match these stages. According to the listing, users who connect Zoom Canvas to Claude can turn ideas into drafts, refine content based on comments, and preview updates right in the chat. The coordinator could give Claude his ideas to get a draft, ask for revisions that follow the committee's comments once they arrive, and look at the updated text inside the conversation. The listing describes the connection more broadly as a way to create, find, edit and share documents without leaving the conversation.